**Will rotating a tunnel token drop live connections?**

*If I rotate the connector token on a Claude API tunnel in the middle of the day, I figure everything connected gets kicked off right away. Correct?*

No. Rotation through `POST /v1/tunnels/{tunnel_id}/rotate_token` invalidates the current connector token for new connections only. Connections that were established before the rotation are not severed.

This cuts both ways. Live connections survive the call, but rotation is also not a way to disconnect something that is already connected. What changes is the next connection: it needs the fresh token that the endpoint returns, and a connector restarted after rotation must use that new value.

The endpoint belongs to the Tunnels API, which is in research preview, requires the `anthropic-beta: mcp-tunnels-2026-06-22` header, and may change without a deprecation period.